A university library's systems administrator inherits a connection between claude.ai and the library's internal catalog server. A colleague set it up earlier and left no notes. Before touching any settings, the administrator wants to know whether this is an older, early-access setup.

The connection is an MCP tunnel, which links Claude to MCP servers on a private network, and it may date from the research preview. The tunnel's page in claude.ai settles the question. A research preview tunnel has any one of these signs:

* The page shows a **Beta** badge.
* The page shows **Beta token**.
* The page has no **Connect tokens** section.

Research preview tunnels have their own procedure, called "Upgrading from research preview." If the catalog tunnel shows one of the signs, the administrator should read that procedure first, before working through the MCP tunnel stack configuration for Claude Enterprise.